**Q: Any ready-made prompts in the Firebase plugin for Claude Code?**

Yes. Besides accepting requests in ordinary language, the Firebase plugin, a Google Firebase MCP integration for Claude Code, comes with built-in prompts. Its listing in the Claude plugin marketplace gives three as examples:

- `firebase:deploy` deploys resources.
- `firebase:init` sets up services.
- `crashlytics:connect` gives access to crash data.

Note the prefixes: the deployment and setup prompts begin with `firebase:`, while the crash data prompt begins with `crashlytics:`, after Crashlytics, whose issues the plugin can track.